Three fixes went into a farm-advice chatbot on Claude Sonnet 5.5 in a single commit: no more truncation, a stable system prompt, and a repaired conversion through the app's message types. Fewer chats lose their reasoning now, but nobody can say which fix helped.

Each of those was an edit that breaks preserved thinking, the Claude API check that a `thinking` block returns with the conversation that produced it. A preserved-thinking migration handles such edits one at a time. Every cause gets its own diff, numbered in the order of application, so truncation might be change 1 and the prompt change 2. Each change shows break share, the share of conversations with a break, before and after.

The production setting, `"error"` or `"drop_block"`, is a separate diff that comes last and needs explicit approval.